**Classification prompt is written. First step to turn it into something our help desk code can call?**

Define the signature of a function that wraps the call to Claude. In Anthropic's Python ticket routing example, the function accepts the ticket text as a string and hands back two values: a one-sentence summary of the request and its intent, which is the category label used for routing.

```python
def classify_support_request(ticket_contents):
    ...
    return summary, intent
```

The body builds the prompt, calls the Claude API, and extracts those two values from the reply. One exception applies. If you already have an automation that classifies tickets with traditional ML, give the Claude wrapper that automation's signature instead of this one.